A developer at a property-listing writer searches a client's record for an explanation of why it isn't marked approved, and finds none. The client, a brokerage, applied directly to Anthropic for zero data retention (ZDR) on Covered Models. A Claude API user profile gives no reason when `programs.efs.features.data_retention_exemption.status` isn't `active`, so diagnosis follows a fixed order:

1. Ask the brokerage whether its application is in review, declined, or still approved.
2. Ask whether it linked the user profile to the organization that Anthropic approved.
3. Confirm that the vendor meets every prerequisite, accepted the Platform Zero Data Retention terms, and set `access_type` to `application`.
4. If the brokerage is approved but the status still isn't `active`, ask the account team to have Anthropic check the user profile.

Meanwhile, the brokerage's requests go through the workspace with 30-day retention.